**Is "attach the identity to the current session's user" safe?**

*Our auth library links any new identity to whichever user the session holds. For sign-up from our Claude connector we skip existing sessions and run Claude sign-in anyway. Any catch?*

Yes, override that default. Treating a logged-in person as logged out is allowed in this beta flow, but they may then sign in with Claude as someone else. In that case, never store the `sub`, the ID token value that you look accounts up by, on the account that the browser was already logged in to.

Which account to use is your decision. Whichever you choose, log the person in to that account and name it on your permission screen, the page where they allow Claude access.